Java projects may rely on annotation processing and may depend on external libraries whose source code lives outside the project. For Claude Code, support for annotation processing and automatic resolution of external library sources are both part of the plugin built on the Eclipse JDT Language Server, published on the Claude marketplace as Java LSP (Eclipse JDT.LS) under the slug `jdtls-lsp`.